Factory is an autonomous software engineering platform that is powered by Claude and listed on the Claude Marketplace. Its listing states the product's role in one sentence: "Factory helps enterprises continuously build and operate production software through governed autonomous engineering." The description covers both building software and operating it in production, and it names enterprises as the intended customers. The word "governed" matches the controls that the listing names for Factory, which are approvals, policies and audit trails.